An agency developer switches all day between two clients, a ramen restaurant group and a kayak outfitter, each with its own Anthropic organization. He worries about applying one client's Claude configuration while signed in as the other.

The Anthropic Terraform provider (beta) can pin a configuration to a single organization:

```hcl
variable "organization_id" {
  type = string
}

provider "anthropic" {
  organization_id = var.organization_id
}
```

Every plan then verifies that the credentials belong to that organization and refuses to proceed if they don't. The ID is UUID-shaped and is listed on the Organization settings page of the Claude Console, as well as in the output of `ant auth status`. He passes it through an environment variable, replacing the zeros with the client's real ID:

```bash
export TF_VAR_organization_id="00000000-0000-0000-0000-000000000000"
```